The Seer webhooks extension of the Sentry autofix quickstart (anthropics/claude-quickstarts) changes when a Managed Agents session begins. Seer is Sentry's root cause analysis feature. The Sentry integration subscribes to the `seer` resource, the session starts on `seer.root_cause_completed`, and `data.root_cause` is passed in the kickoff, so the agent begins from a finished analysis instead of waiting on it. Two conditions apply. The delivery goes through the same signature check in `src/app.ts` before anything reads it. Seer's text is fenced as untrusted data, as `kickoff()` fences the issue title, because it derives from error data that outsiders can write.